**Our legacy handler runs a regex over exception text to guess what went wrong with a Claude API call. Is there something sturdier in the PHP SDK?**

Drop the regex and read the error's type. The Anthropic PHP SDK's `\Anthropic\Core\Exceptions\APIStatusException` exposes a `->type` property meant for programmatic error classification. Its value is a string such as `"rate_limit_error"` or `"overloaded_error"`, and other values exist, so keep a default branch.

```php
try {
    $client->messages->create(...);
} catch (\Anthropic\Core\Exceptions\APIStatusException $e) {
    $label = match ($e->type?->value) {
        'rate_limit_error' => 'rate limited',
        'overloaded_error' => 'overloaded',
        default => 'other API error',
    };
}
```

The string sits one level down, on `->type`'s `value`, and is read with PHP's nullsafe `?->` operator.